Existing code, code that Claude is in the middle of writing, and pull requests are each covered by a different tool on Anthropic's Claude Code for Enterprise page. Issues in existing code are found by Claude Security (beta), which also suggests fixes. Code being written by Claude is reviewed along the way by the optional security guidance plugin. Pull requests can be checked automatically by Code Review, limited to the repositories the team selects.